On-demand runners, the one-runner-per-session model in Claude Code self-hosted environments (public beta on Team and Enterprise plans), improve credential hygiene compared with a fixed fleet. In a fixed fleet, every runner host has the environment secret and also runs user sessions. With on-demand runners, the orchestrator process holds the secret and calls your `spawn-runner` hook to start runners. The secret stays only on the orchestrator host, provided the hook starts each runner on a different host. A spawned runner receives a single-use work order, which registers exactly one runner and then expires.